A researcher looking for case law may have a legal concept in mind or may want to match exact wording. The Descrybe Legal Engine listing in the Claude marketplace says its Descrybe Connector, which gives Claude research tools for U.S. primary law, can search cases either way. Among the connector's tools, the two named for case searching are `search_cases_by_concept` and `search_case_text`.